Bearer tokens let a team reach Amazon Bedrock without managing AWS credentials, IAM roles or account-level permissions. In Ruby, Anthropic's SDK takes the token when the client is constructed, together with a region:

```ruby
client = Anthropic::BedrockClient.new(
  api_key: "your-bearer-token",
  aws_region: "us-west-2"
)
```

After `message = client.messages.create(...)` returns, `message.content.first.text` holds Claude's reply text. The keyword that receives the Bedrock bearer token is named `api_key:`, and the region keyword is `aws_region:`.